**Anything I should know before turning on `logging.errors` for our self-hosted Claude Managed Agents server?**

One thing: an error message can quote a value that the client sent, so such values can appear in your log once the setting is on.

The setting decides whether the log includes the error messages of `4xx` and `5xx` responses. It defaults to `false`, which leaves them out. Enable it in the YAML settings file:

```yaml
logging:
  errors: true
```

Its environment variable is `CMA_LOGGING__ERRORS`. After editing the file on Docker Compose, run `docker compose restart cma-server` from the file's directory and confirm that `docker compose ps cma-server` shows `healthy`, since the restart succeeds even when the server can't start.